A developer of a recipe-planning chatbot wrote a helper that strips old reasoning from the history before resending a declined request to another Claude model. It worked until he began attaching a credit token to redeem fallback credit.

What to do with earlier `thinking` and `redacted_thinking` blocks depends on the kind of retry:

* With server-side or client-side fallback, the blocks are handled for you.
* In your own retry with a credit token, send them unchanged. The retry must match the refused request, and removing the blocks fails that match.
* In your own retry without a token, either keeping or removing them works.

His helper should be switched off whenever a token is sent. For tokenless retries, he should keep the blocks when the fallback model can read them. Some models read Claude Haiku 5.5's blocks, for instance.